**The Files API upload gave me back an `id`. Now what? I want cited answers in Python.**

Use that `id` as the `file_id` in a `document` block whose source type is `file`. With the Claude API Python SDK, where `file_id` holds the value returned by the upload, the block looks like this:

```python
{
    "type": "document",
    "source": {"type": "file", "file_id": file_id},
    "title": "Document Title",
    "citations": {"enabled": True},
}
```

Place it in the `content` list of a user message, follow it with a `text` block containing your question, and send the message with `client.messages.create`. The source needs just those two keys, and its shape is identical whether the uploaded file is plain text or a PDF. A PDF must have extractable text to be cited, because Claude can't cite images.